**Trust, Hostnames, Key: the three required results**

Trust, Hostnames and Key are the results of the OpenSSL check on a server certificate for a Claude Enterprise MCP tunnel, and passing takes all three.

- **Trust:** `openssl verify` prints `tls.crt: OK`.
- **Hostnames:** the subjectAltName has a `DNS:` entry for each route's hostname, or the wildcard for your tunnel domain.
- **Key:** the public key comparison prints `key matches`, with no passphrase prompt.

When any is absent, compare both certificates with the certificate requirements and issue a server certificate that passes.